**The bearer token of the Managed Agents TypeScript MCP server**

The bearer token of the HTTP server in the Claude Managed Agents TypeScript MCP server quickstart (anthropics/claude-quickstarts) carries broad access, and the README warns about it before any network deployment. Whoever holds the token can list, read and run every agent in the workspace to which the server's Anthropic credentials belong, and those credentials are billed for it. Two settings narrow this reach, `ALLOWED_AGENT_IDS` and `ALLOWED_HOSTS`, and both appear in `.env.example`.